**Q: After a Claude Desktop update, one of my plugin's skills vanished, but only when I work over SSH. Where did it go?**

Claude Desktop v19.56994.1 (December 22, 2026) changed SSH sessions in the Code tab to load the same plugin skills as sessions on your own computer. This matters when a plugin's marketplace entry lists only some of the skills in its repository. In that case the unlisted skills may no longer load on SSH hosts.

Check whether the plugin's marketplace entry lists the skill you are missing. To get the skill back, install a plugin that does list it.